**Quick check, TypeScript, Claude Managed Agents: my `break` in the idle case doesn't leave the event loop, and I'm unsure every idle should exit anyway. What's the fix?**

There are two separate problems. A bare `break` inside `switch` leaves only the `switch`, so label the `for await` statement and break to that label. Then look at the stop reason. On `session.status_idle`, a `stop_reason.type` of `requires_action` means the session is waiting on your client, and you should keep streaming. Any other stop reason ends the turn.

```typescript
const stream = await client.beta.sessions.events.stream(session.id);

loop: for await (const event of stream) {
  switch (event.type) {
    case "session.status_idle":
      if (event.stop_reason.type !== "requires_action") break loop;
      break;
    case "session.status_terminated":
      break loop;
  }
}
```

The plain `break` in the idle case covers `requires_action` and returns you to reading events.